# Troubleshooting: A Claude API Stream Error Skips My Specific Handlers

**Symptom.** A streaming call through a Claude API SDK prints part of a response and then fails. The branches written for a particular HTTP status or for a particular error code's class never run, and no automatic retry takes place.

**Cause.** The API sent HTTP 200 when the stream opened. Any later problem is reported inside the stream as an error event, and the SDK does not retry the request in that situation. The resulting error has the status 200 or no status at all, which is why status branches and per-code classes miss it.

**What to catch.** All error events arrive as one type per SDK:

- Python: `APIStatusError`
- TypeScript: `APIError`
- C#: `AnthropicSseException`
- Java: `SseException`
- PHP: `APIStatusException`
- Go: `*anthropic.Error`
- Rust: `StreamError::Event`

**Fix.** Catch that type and tell errors apart by `error.type`. In Python, on the latest SDK version, the value is in `e.type`:

```python
client = anthropic.Anthropic()

try:
    with client.messages.stream(
        model="claude-opus-5-6",
        max_tokens=1024,
        messages=[{"role": "user", "content": "Hello, Claude"}],
    ) as stream:
        for text in stream.text_stream:
            print(text, end="", flush=True)
except anthropic.APIStatusError as e:
    if e.type == "overloaded_error":
        print("\nOverloaded:", e.api_message)
    else:
        raise
```

The handler deals with `overloaded_error`, prints the API's message from `e.api_message`, and re-raises every other type.

**If the handler still does not fire.** The connection may have dropped in mid-stream. No error event is sent in that case, and the connection branch (`anthropic.APIConnectionError` in Python) might not catch the failure either.